**Q: Our editors think in word counts. How do I translate Claude context windows for them, and is one conversion enough?**

You need two conversions, because the tokenizer (the component that splits text into tokens) changed with Claude Opus 4.7. For Claude Haiku 4.5, tell them that its 200K-token window takes roughly 150k words. Models that came before Claude Opus 4.7 fit about 750k words into 1M tokens. On the current tokenizer, introduced with Claude Opus 4.7, 1M tokens covers roughly 555k words, or 2.5M Unicode characters. The same manuscript therefore uses more tokens on the current tokenizer than on the earlier one. All of these are approximations, so leave some margin.